How does an agent's `tools` array refer to an MCP server in Claude Managed Agents (beta header `managed-agents-2026-04-01`)? It uses the server's name, not its address. Suppose the `POST /v1/agents` JSON declares this server in `mcp_servers`:

```json
{ "type": "url", "name": "my-tools", "url": "https://my-mcp-server.example.com/sse" }
```

The `tools` array then gets an object that repeats `my-tools` as `mcp_server_name`. The tool type for that object is `mcp_toolset`:

```json
{ "type": "mcp_toolset", "mcp_server_name": "my-tools" }
```